**Q: Added a setup script that writes my preferences to `~/.claude/CLAUDE.md`. How can I tell whether the cloud session really loaded it?**

Start your next Claude Code cloud session, run `/context`, and look under **Memory files**. You should see `/root/.claude/CLAUDE.md` listed there, which confirms the file was picked up. Note that the entry appears with the `/root/` path rather than the `~` your script used. This check applies to an Anthropic-hosted environment, where a setup script on one of your own environments can write that file, and Claude Code then loads it as user instructions for the session.